**Q: Saving a contact that's already in Common Room: does that update the existing record?**

Yes. According to the contact-research skill in the Common Room plugin (Anthropic's `anthropics/knowledge-work-plugins` repository), contacts upsert: a save creates the contact if it is new and updates it if it already exists. In the skill's words, "Contacts upsert, so saving one that already exists updates it." A save can therefore change a record that your workspace already holds. The same skill tells Claude to ask before every write and show you the fields and values first, which lets you see what would be written before it happens.